**Q: What exactly gets attached when Claude reads a legacy file with the code-modernization pane's X-ray reads on?**

A: X-ray reads, a feature of the code-modernization plugin's live pane in Claude Code, applies when Claude reads a file in the system's code under `legacy/<system>/`, followed through a symlink. What the analysis already established about that file rides along as context that only the model sees:

- the callers, callees and data stores recorded in the map of the code
- the business flows that pass through the file
- the rules in `BUSINESS_RULES.md` that cite it
- any rule a reviewer disputed
- whether the file has already been transformed

When the read covered only a window of the file, the cited rules are narrowed to the lines just read.